Having seen Python colleagues fetch a turn's tool output with one method call, the Ruby developer of a dog-grooming salon's scheduler looks for the same thing and cannot find it. She wants to check what the calendar lookup returned before Claude (claude-opus-5-6) offers a slot.

The Ruby SDK's tool runner, the beta helper created with `client.beta.messages.tool_runner`, has no hook that returns tool results. Its timing gives access instead. When `runner.next_message` returns, the runner has already executed the turn's tools and appended their results as the last message, under the user role. Claude has not received them yet, because they go out with the next request.

```ruby
message = runner.next_message
tool_results = runner.params[:messages].last
```

Any check on `tool_results` belongs between this point and the next call that advances the runner.